**Claude Tag can't reach a host from its sandbox. Why would the request get blocked?**

Outbound requests from Claude Tag's sandbox in an Anthropic-hosted environment pass through Agent Proxy, the network boundary that checks them against your rules. A request is blocked when it matches none of three things: a connection rule, a domain entry, or an environment setting. A connection is a service you added to an access bundle. A domain entry lets a host through with no credential attached. The environment sets the network level that sessions run at.

Check the protocol as well. Only HTTP and HTTPS cross Agent Proxy at all, so traffic over any other protocol won't get through.